Reviewing a pull request for a karaoke-bar lyric parody machine, a senior engineer spots a hand-built worker pool. Its only purpose is to keep the calling thread free while Claude's verses trickle in.

That pool duplicates something the Anthropic Java SDK already has. Unless configured otherwise, every client runs async streaming on its own dedicated cached thread pool `Executor`, so the stream does not block the current thread. No executor argument is needed:

```java
AnthropicClient client = AnthropicOkHttpClient.fromEnv();

MessageCreateParams params = MessageCreateParams.builder()
    .maxTokens(1024L)
    .addUserMessage("Write a parody chorus about Mondays")
    .model(Model.CLAUDE_OPUS_5_6)
    .build();

client.async().messages().createStreaming(params).subscribe(chunk -> {
    IO.println(chunk);
});
```

The pool exists per client, and an application should create just one client, because connection and thread pools are more efficient when requests share them. Teams that want different threading can pass an `Executor` to `subscribe()` or set `streamHandlerExecutor` on the client builder.